"I removed that tool an hour ago, so why does this session still have it?" The question comes from an administrator at a podcast network whose show-notes agent was flagged by risk detection.

In Claude Managed Agents, existing sessions keep the tools that they started with. Changing the agent's tools therefore leaves those sessions as they were. After fixing the agent, the administrator interrupts any running sessions. Then, for each of the agent's sessions, she either updates its tools or archives it.

Archiving carries a cost: an archive can't be undone, and an archived session can lose its files. For a session that holds draft notes the producers still want, she chooses to update the tools.